**Surely Mythos can drive a browser on any of the cloud platforms that offer the tool?**

It can't be assumed. Comparing Amazon Bedrock (bedrock-runtime), Claude Platform on AWS, and Microsoft Foundry (hosted on Azure), only bedrock-runtime lists Claude Mythos models for the browser use tool (`browser_toolset_20260801`, used through the Messages API). Even there the coverage is partial: Claude Mythos 5.2 and Claude Mythos 5.1 are listed, while Claude Mythos 5 is not. Claude Platform on AWS and Azure-hosted Foundry list no Mythos model for the tool. Also keep bedrock-runtime apart from the platform listed simply as Amazon Bedrock, which has a different list: Claude Mythos 5.1 and Claude Mythos 5, without Claude Mythos 5.2.